# Exercises: will the Claude Haiku 5.5 thinking block survive?

A thinking block is the part of a Messages API response that carries the model's reasoning, and code sends it back as part of the history. Decide what happens in each case, then read the answer.

**1. A tutoring app writes the current time into `system` on every request to Claude Haiku 5.5.**

Earlier thinking blocks become invalid. A Claude Haiku 5.5 block holds only while all that preceded it stays the same, and the `system` prompt is part of that, along with `tools` and each earlier message.

**2. The same app leaves `system` alone and adds the student's new question at the end of `messages`.**

The blocks remain valid. This is the append-only pattern that Claude Haiku 5.5 conversations should follow.

**3. A developer removes a tool mid-conversation, gets no 400 error, and concludes the edit was safe.**

The conclusion doesn't follow. The prefix check tests whether the content ahead of a thinking block is unchanged, and failing it produces a 400 error in some cases and none in others. Code has to handle both.

**4. A batch job resumes stored Claude Haiku 5.5 sessions with an unchanged history, using an unrelated account.**

An intact history isn't sufficient. The blocks work only in the producing account or one linked to it, so the job should use the account that produced each session.

**5. A router promotes a session from Claude Haiku 4.5 to Claude Haiku 5.5. What should it send?**

It should send the entire history. That switch keeps the conversation's reasoning.